A developer building an automation assistant for a photo archive tried Claude's sandboxed code tool in early summer 2025 and set it aside. It ran only Python, while her workflow depended on shell commands, editing files in place, and producing small JavaScript helpers.

That limitation belonged to the original code execution tool, launched in beta on May 22, 2025 to run Python code in a secure, sandboxed environment. On September 2, 2025, Anthropic launched v2 of the code execution tool in beta, and it replaced the Python-only version. The v2 tool brought Bash command execution and direct file manipulation, including writing code in languages other than Python. Each item on her list has a counterpart there: Bash for the shell steps, file manipulation for the edits, and other languages for the helpers. She should build on v2, noting that it launched as a beta.